Storage access and key access come from separate Anthropic AWS accounts, so an allowlist of expected callers for Enterprise Frontier Safeguards, in beta on Claude Platform, can't reuse one number for both. In AWS CloudTrail, calls to your customer-managed encryption key show account `915198916910`. Role assumptions for your Amazon S3 bucket, recorded as `AssumeRole` calls in **Event history** in `us-east-2`, should come from the account in your setup file, and the Claude Console's setup files name `804820989669`.